**Total seat allocation on a Claude Team plan**

The total seat allocation is the number of seats of each type that a Claude Team plan holds, for example 30 Standard seats and 10 Premium seats. Seat types can be mixed, and within the allocation users can be assigned and reassigned between them as needed. Premium includes everything in Standard plus higher usage limits, so it suits power users who need more capacity, while the rest of the team stays on Standard.